Diligence instructions, prompt lines that ask Claude to be extra careful, raise the cost of a Claude app through identifiable mechanisms. In benchmark measurements, "verify twice" led to duplicate lookups and to re-deliberation, where a decision already reasoned through is reasoned through again. "Be maximally thorough" worked differently: it produced tool calls that the task did not need. In each case the few words of the instruction were not the expense. The expense was the additional activity they set in motion.